**The `--permission-mode` flag**

`--permission-mode` sets the permission mode for the single Claude Code session you're about to start. The permission mode governs which actions Claude takes without asking. Two examples, the first for Manual mode (config value `default`) and the second for plan mode:

```bash
claude --permission-mode default
claude --permission-mode plan
```

The flag also works together with `-p`, which makes a non-interactive run. In a new terminal session, Claude Code checks it before `permissions.defaultMode` in a settings file.